# How PR Steward appears on GitHub and what it can reach

PR Steward, part of Claude Code, is an agent that works on a team's open GitHub pull requests. Each pull request is handled in a cloud session. On GitHub, PR Steward's actions come from an app identity: the Claude GitHub App (https://github.com/apps/claude), or, on GitHub Enterprise Server, the app that the organization created. The access described below applies to sessions in an Anthropic-hosted environment.

**Repositories.** A session begins with the repository that the pull request belongs to, and it both reads and writes that repository. Two paths lead beyond it. The session can fetch public repositories on github.com, and GitHub search on github.com can return results from other github.com repositories that the organization has added for PR Steward.

**Permissions.** The app has read and write access to contents, pull requests, and issues. The organization's installation of the app can grant more:

- read on checks and statuses
- write on Actions
- on github.com, write on workflows, which lets PR Steward push changes to workflow files

**Token.** The session's GitHub requests rely on the app's token, but that token is kept outside the session's sandbox. By default, the session's `gh` and `git` requests pass through Anthropic's service, and the service adds the token to them.

As an example, suppose an organization has added two github.com repositories for PR Steward, `web` and `api`. A session for a pull request in `web` starts with read and write access to `web`, and a GitHub search in that session can still surface results from `api`.